# Fitting the Profile to the Practitioner

The Regulatory Counsel plugin in Anthropic's claude-for-legal repository keeps a practice profile, a configuration file written from a template during `/regulatory-legal:cold-start-interview`. Several of the skill's instructions adjust that template to the person using it.

The first adjustment concerns role. Claude is told to write `## Who's using this`, `## Available integrations` and `## Outputs` right after the first section of the config, as the template lays out. Since an `## Outputs` section already exists, Claude merges into it, and the merge makes the work-product header conditional on the user's role.

A second adjustment concerns escalation, the handling of findings that call for someone besides the user. For a solo practitioner or small firm without hierarchy, the skill drops the escalation-chain questions. In place of "who approves a material gap response," it asks "when do you pull in outside counsel or a colleague for a second opinion," and the escalation field is read as *consult* instead of *route for approval*. Government, legal aid and clinic users are asked about their supervision structure and any limits on their practice. Their profile retains the escalation structure while its roles take local labels such as supervising attorney, director or oversight committee.

The last adjustment covers practices that the standard categories assume away, including maritime, military justice, tribal court, pro bono panel, academic consulting, amicus-only, public international law and international arbitration. Here the user describes the work freely, and Claude builds the profile from that account, skipping or adapting questions that do not apply and marking each template field as filled, adapted or left empty. The skill states its reasoning directly: "A profile built from a forced fit is worse than a sparse profile built from what's actually true."